On a video streaming company's admin wall screen, a tile titled "busy today" omits an engineer who has been coding with Claude all morning in a conversation opened last Tuesday. The tile asks the Compliance API's local session list (Claude Enterprise only) for `created_at.gte` set to midnight, and the `created_at` filters bound sessions by first activity.

The filter for last activity is `updated_at.gte`. It matches sessions whose last inference call, meaning the client's latest call to the Claude API, is at or after the given time. That makes it the filter for polling sessions active since a previous pass:

```bash
curl --fail-with-body -sS -G \
  "https://api.anthropic.com/v1/compliance/apps/sessions/local" \
  -H "x-api-key: $ANTHROPIC_COMPLIANCE_ACCESS_KEY" \
  -H "anthropic-version: 2026-10-21" \
  --data-urlencode "updated_at.gte=2026-07-09T00:00:00Z"
```

It can be combined with `created_at` filters. Ordering stays newest first by `created_at`, and pagination works as before.